**Two renamed Skill attributes**

An internal catalog page at Tobias's logistics company lists each Skill's readable title and its newest revision. The page breaks after he bumps the Anthropic Ruby SDK, and so does the form that creates new Skills.

Version 1.67.0 (2026-08-27) renamed both attributes on `Anthropic::Beta::BetaSkill`, the Skill object returned by `client.beta.skills.create`, `retrieve` and `list` in the beta Skills resource. `display_title` became `display_name`, and `latest_version` became `latest_version_id`.

```ruby
# skill is an Anthropic::Beta::BetaSkill
skill.display_name       # was display_title
skill.latest_version_id  # was latest_version
```

The first rename also covers input, which explains the broken form: the keyword for `client.beta.skills.create` is `display_name:` rather than `display_title:`. Tobias updates the two reads in the catalog and the keyword in the create call.